Four choices are put to a law clinic student whose search in a tool such as Westlaw or CourtListener turns up little: widen the query, switch research tools, turn to the web, or stop and raise the gap with a supervisor. Web results carry the tag `[web search — verify]` and should be confirmed against a primary source before use. Claude is told to state the result count before listing these choices, and the supervising attorney determines if lower-confidence sources are acceptable. This procedure comes from `research-start`, a skill in the legal-clinic plugin of Anthropic's claude-for-legal repository.